**My chat started with no tools at all. Can I still bring in a file reader?**

*Running Claude conversation, empty tool list, shared instruction file in `system`. I heard deferred loading adds a tool without invalidating thinking.*

Not from an empty list. Adding a tool to `tools` mid-conversation counts as an edit. The way around that is to append it with `defer_loading: true` and announce it with a `tool_addition` block, under the beta `mid-conversation-tool-changes-2026-07-01`. That route requires a non-deferred tool to be in `tools` already.

Lacking one, move the file's text, delete all earlier `thinking` and `redacted_thinking` blocks (once, between tool rounds, as a recorded strip), and add the file reader as a regular tool in that same request.